**Is it possible to spin up a new workspace from code? I'd also love to print out all the workspaces in our org. We're a TypeScript shop.**

Both are available in the Anthropic TypeScript SDK through `client.organization.workspaces`, where `client` is your SDK client.

```ts
// POST /v1/organizations/workspaces -> Workspace
client.organization.workspaces.create({ ...params });

// GET /v1/organizations/workspaces -> WorkspacesPage
client.organization.workspaces.list({ ...params });
```

A new workspace comes from `create`, which takes a params object, sends a POST to /v1/organizations/workspaces and returns a `Workspace`. For your printout, call `list`, which also takes a params object, sends a GET to that path and returns a `WorkspacesPage`. Workspaces are nested under `organization` in the SDK, just as the URL is nested under /v1/organizations.